**Shape of the `INVALID_JSON` tool result**

`INVALID_JSON` is the wrapper key for returning rejected tool input to Claude so that it can retry. It is used when input from an `eager_input_streaming` tool fails validation and the client holds the `tool_use` block: a manual loop after `finalMessage()` or `get_final_message()`, or a raw SSE client. The tool is not run, and this goes back:

```json
{
  "type": "tool_result",
  "tool_use_id": "toolu_01...",
  "is_error": true,
  "content": "{\"INVALID_JSON\": \"<the unparseable input you received>\"}"
}
```

A JSON library must produce the wrapper, since string concatenation would leave quotes in the bad input unescaped.